In a garden irrigation controller, Claude checks the weather before a watering schedule is set. The developer's logs show the weather function being called with no location at all, because the code runs it the moment the tool call first appears in the stream.

That first appearance in a Claude Messages API stream is the `content_block_start` event of a `tool_use` block, the part of the reply that represents a tool call. It carries the call's `id` and the tool's `name`, but its `input` is an empty `{}`:

```sse
event: content_block_start
data: {"type":"content_block_start","index":1,"content_block":{"type":"tool_use","id":"toolu_01T1x1fJ34qAmk2tNTrN7Up6","name":"get_weather","input":{}}}
```

The real arguments come later, in `content_block_delta` events. The controller should record the `id` and `name` from the opening event, collect the input from the deltas that follow, and run the tool only when the stop reason is `tool_use`.